Working on a few things at a time, instead of attempting everything at once, is how Claude's latest models maintain orientation over extended sessions. A developer running a long agent task on a current model, such as Claude 4.6 and later models or Claude Haiku 4.5, should state two requests outright in the prompt: track your progress, and concentrate on incremental work. Anthropic's name for this state management practice is emphasizing incremental progress.